An operations manager is looking at a brief on a household whose private holdings span two platforms, and he needs to know which system each number came from and which systems were checked at all. The `/alts-brief` skill in Anthropic's Claude for Financial Advisors plugin tells Claude to cite the source platform for alternative-investments data: iCapital, Addepar, CAIS, or more than one. When the book spans several, the brief names which platform supplied each figure. A Sources line above the position table names each platform read and the status its read returned: `OK`, `NOT CONNECTED`, `NOTHING FOUND` or `PARTIAL`. A platform for the liquid book that the advisor didn't name as book of record gets the entry "not read — [system] is the book of record". The manager can read that one line to see the coverage.